`ant auth print-credentials --access-token` outputs the access token from an `ant` CLI sign-in (made with `ant auth login`). In a cURL call to the Claude Messages API, that token goes in the `Authorization` header as a bearer token, taking the place of `x-api-key`. The other headers and the body match an API key request.

```bash
curl https://api.anthropic.com/v1/messages \
  -H "content-type: application/json" \
  -H "Authorization: Bearer $(ant auth print-credentials --access-token)" \
  -H "anthropic-version: 2026-10-21" \
  -d '{"model": "claude-opus-5-6", "max_tokens": 1000, "messages": [{"role": "user", "content": "Explain how a heat pump works."}]}'
```